**Q: Can I skip straight to running the Train the Trainer workshop, or should I take something first?**

The recommendation is to take one course first. Before you facilitate the workshop from the Claude Academy course AI Fluency for pK-12 Train the Trainer, complete AI Fluency for pK–12 Educators yourself. The reason is practical: the workshop is built around the 4D Framework (Delegation, Description, Discernment, and Diligence), and finishing the educators' course means you have developed your own fluency with that framework before you guide other people through it.